`TASK_MAX_OUTPUT_LENGTH` is a Claude Code environment variable that no longer does anything. It was removed in v2.1.277, together with the `TaskOutput` tool that it sized, and is now a no-op. Previously, it set the maximum number of characters of a background task's output that `TaskOutput` kept. In place of that tool, Claude reads a background task's output file with the `Read` tool.